**Do I need to tell Claude to read our instruction files every time I start a Slack thread?**

You don't. Once Claude Tag clones a repository into a session, these files load on the next turn:

- `CLAUDE.md` at the repository root
- `.claude/CLAUDE.md`
- `.claude/rules/*.md`

Their guidance reaches Claude with no extra prompting from you. The trigger is the clone, and a session begins with no repositories checked out, so name the repository in your first message. Treat what these files say as guidance for Claude. A requirement that has to be enforced on a pull request, such as a label or a passing check, belongs in a repository rule.